Reducing surprises about shipping, variants and payment is the aim of the skill that looks at why shoppers drop off in a Big Cartel cart or checkout. It works from merchant-supplied funnel data combined with public signals from the storefront. In the Claude marketplace plugin BigCartel Sales & CRO Skills - Automations.app, this skill is named audit-big-cartel-cart-and-checkout.